The person most likely to tinker with Claude's instructions at a 3D-printing service is its founder, who is also an organization owner. The developer who manages the Slack configuration through Terraform assumes that any lock would exempt the founder and plans to ask nicely instead.

Claude Tag read-only mode has no such exemption. While this organization setting is on, claude.ai and Slack refuse restricted manual changes, such as turning Claude on or off or changing instructions and the model, even from an organization owner. The Claude Tag read-only mode rules list the exceptions.

The founder keeps one power: an owner can turn the mode off, using **API / Terraform read-only mode** on the **Advanced** tab of Claude Tag's **Slack** page in claude.ai. It then refuses nothing until an owner turns it back on. The Claude Tag API is in beta, for Claude Enterprise organizations only.